**Q: Binder Gauntlet back-test: which programs, which target, how many sequences?**

Twenty-six public sequences went through the screen described in `rubric.md` Part 3 of Binder Gauntlet, the binder design skill in Anthropic's anthropics/life-sciences repository. The screen uses three structure-prediction setups: ESMFold2 in its fast single-sequence configuration, ESMFold2 in its full configuration with the target's alignment, and Protenix with the target's alignment. Every sequence was scored against the same 115-residue PD-L1 construct (UniProt Q9NZQ7, residues 18–132). One caution applies if you try to reproduce the numbers: the programs were run in accelerated open builds, and other builds of the same programs may give values that differ in the second decimal.